Wei, a QA engineer at a furniture retailer, wants to test what the assistant does when a shopper with a full cart asks to swap the lamp. Replaying ten messages to reach that moment seems slow and unreliable.

Anthropic's September 2, 2026 guide to commerce agents recommends evaluating snapshots, not conversations. The model's API is stateless, so output is a function of the system prompt, the tools, and the messages array. Any state a conversation can reach can be constructed directly. Wei builds the test state, appends the test user message, and lets the agent run from there.

She then grades the outcome: the final state and the rendered response, including the arguments of the last write. In most cases the guide recommends against grading the path the agent took, because such test cases are brittle and restricting.